A hospital-cafeteria ordering service runs one Terraform configuration three ways: from CI with a federation profile, from laptops with a login, and from an old job with a Developer API key. The lead wants to predict where each run lands.

For the Anthropic Terraform provider, the credential type decides:

- **Federation profile**, unless `org:admin` is its only scope: the workspace of its federation rule. When the rule covers all workspaces or more than one, the profile file's own `workspace_id` setting applies, and the provider block's doesn't.
- **Login**, unless `org:admin` is its only scope: the workspace picked at sign-in, or else the organization's default workspace.
- **Workspace-scoped Developer API key**: the workspace it is scoped to.

CI's rule covers two workspaces, so the lead sets `workspace_id` in CI's profile file. A laptop user who picked no workspace at sign-in acts in the default workspace.